**We have dozens of queues to set up in Zoom Contact Center, and I really don't want to create them one call at a time. Is there a bulk option?**

There is. The Zoom Contact Center API, as inventoried in the partner-built Zoom plugin for Claude, handles queues in bulk at `/contact_center/queues/batch`. A POST there batch-creates queues with a template (operation ID `Batchcreatequeueswithatemplate`), and a DELETE there batch-deletes queues (`Batchdeletequeues`).

To see which queue templates exist, call GET `/contact_center/queue_templates` (`Listqueuetemplates`). To fetch one template, call GET `/contact_center/queue_templates/{queueTemplateId}` (`getQueueTemplate`). The template endpoints sit under `queue_templates`, a separate path from `queues`.